A contractor scoping a drone-photo stitching tool has three blanks left in her estimate: which interface gives the agent a container for running scripts, how mature it is, and which models work with it. She expects to fill them in separately for each cloud the client might use.

One set of answers covers everything. Cloud sandboxes are supported through the Managed Agents API, its status is Beta, and the models entry is all models. Those values are identical for the Claude API, Claude Platform on AWS, and Claude Models on Google Cloud (Anthropic managed). The required beta header is `managed-agents-2026-04-01`.

A sandbox comes from starting a session with an environment, the saved sandbox configuration. With an agent and environment already created, the Python SDK call is:

```python
session = client.beta.sessions.create(
    agent=agent.id,
    environment_id=environment.id,
)
```